An engineer building an internal admin dashboard for a retail chain needs a name for the data structure that holds one fetched role. She has been calling it "RoleThing" in her notes and would rather match Anthropic's own term. She also wants to tell her lead how mature the call is.

The call is Get RBAC Role, `GET /v1/organizations/rbac_roles/{rbac_role_id}`, which retrieves one role-based access control (RBAC) role by ID. It returns a `BetaRBACRole` object, and that is the name she can adopt for her structure. As for maturity, the endpoint is filed under the beta organization part of the Claude API reference, so she should describe it to her lead as beta.

Her dashboard can rely on the call only if the retail chain is a Claude Enterprise organization, because the RBAC Roles API is not available to other organizations.